A team building a recipe-suggestion app wants to call Claude through its Google Cloud project, using a small HTTP wrapper written in-house. The wrapper still points at `https://api.anthropic.com`, and the developer needs the address to use instead.

Claude Models on Google Cloud (Anthropic managed) is the Claude API, run by Anthropic and reached through a Google Cloud project. It serves Claude API endpoints under a base URL that names the project, a location and the workspace:

```text
https://claude.googleapis.com/v1/projects/{project}/locations/global/workspaces/{workspace}/invoke
```

The wrapper fills in the project ID and the workspace ID, which starts with `wrkspc_`, and then appends the ordinary Claude API path. For recipe suggestions through the Messages API, the path is `/v1/messages`:

```text
https://claude.googleapis.com/v1/projects/my-project-id/locations/global/workspaces/wrkspc_01AbCdEf23GhIj/invoke/v1/messages
```